A teleprompter product already has a custom tool called `scroll` that advances the presenter's script. After the team gives Claude Opus 5.5 control of the studio desktop, requests to roll a file list move the script instead.

The Claude API's computer use toolset, `computer_toolset_20260801`, has 17 member tools, and `scroll` is one of them. A call has no `action` field. The block's `name` is the action, and `input` holds only that member's parameters:

```json
{
  "type": "tool_use",
  "id": "toolu_01Yc5h8UmZ2xNv4qA7bP9fRd",
  "name": "scroll",
  "toolset_name": "computer",
  "input": { "coordinate": [500, 400], "scroll_direction": "down", "scroll_amount": 3 }
}
```

What marks this as a desktop action is `"toolset_name": "computer"`. The handler should route on the pair (`toolset_name`, `name`). A custom tool in the same request may share a member's name, and a later toolset version can add members, so the name alone is not enough.